The §207(e) checklist is what the Claude for Legal contributing guide says an FLSA back-pay skill should contain. A back-pay computation, in the guide's view, should not get the regular-rate formula right only because the model happens to remember §207(e). The checklist forces four items into every answer:

- the inclusions
- the 0.5× vs. 1.5× posture
- the liquidated-damages doubling
- the statute-of-limitations (SOL) lookback